`runner_pool_restricted` is the error a Terraform apply receives when it would change or clear the ID of a restricted runner pool stored on a Claude Tag channel or workspace. None of that resource's changes are stored. A resource's first apply is subject to the error, and so is an apply of `settings = {}`. Once an organization owner moves a channel or workspace onto a restricted pool, every apply fails until the `environment_id` setting names that pool. The Claude Tag API is a beta for Claude Enterprise organizations.